**The judge's verdict format in the Claude Cookbook RAG guide**

End-to-end evaluation in the Claude Cookbook guide "Retrieval augmented generation" (RAG), published July 2, 2024, uses a judge model. For each test question, the judge compares the Generated Answer from the RAG pipeline with a reference called the Correct Answer. Its verdict is XML: a `<content>` element that holds an `<explanation>` and an `<is_correct>` value of `true` or `false`.

```xml
<content>
<explanation>The Generated Answer is correct...</explanation>
<is_correct>true</is_correct>
</content>
```

The recorded run used Claude 3 Haiku for generation and Claude 3.5 Sonnet as the judge.